Raúl studies bird migration and wants a many-step analysis of tracking data to proceed while he prepares field equipment. Whenever he walks away, he worries that he will return to find Claude waiting on a question.

The **Auto** permission setting in Claude Science fits his afternoon. Claude Science lets Claude write and run code in a chat to analyze data, and its permission setting, located in the message box, governs how independently Claude works. With Auto selected, Claude keeps going rather than stopping to ask about every step. Oversight does not disappear: automated safety checks run before Claude takes most actions, though "most" does not mean all. Raúl chooses Auto in the message box, and it covers that whole conversation. Claude can make mistakes, so he should check the results himself before relying on them.